Tool arguments take two different shapes on the Claude Messages API, depending on when they are inspected. In the completed message, the `input` of a `tool_use` block is an object in every case. During streaming, the same data arrives as string pieces of JSON such as `"{\"location\": \"San Fra"`, which is not a complete JSON document. Each piece sits in the `partial_json` field of a `content_block_delta` event whose delta type is `input_json_delta`.